**Finding the date and the amount of a cost entry**

Dates and amounts live at different levels of the JSON that Anthropic's Usage & Cost Admin API returns for costs. The date belongs to the time bucket: take the first 10 characters of its `starting_at` timestamp. The `amount`, `currency`, `workspace_id` and `description` belong to the entries in that bucket's `results` list. All buckets sit in the `data` array of the `cost_report` response, so reading it takes two nested iterations. In Python, with `response` as the parsed JSON:

```python
entries = [
    (bucket["starting_at"][:10], result.get("description", ""), result.get("amount", 0))
    for bucket in response.get("data", [])
    for result in bucket["results"]
]
```